A refused request to Claude Fable 5.2 ends right there unless the caller has asked for a backup model, because refusal fallbacks on the Claude API must be opted into. For that reason, code written for `claude-fable-5-2` should include the beta `fallbacks` parameter as a matter of course, for example `fallbacks=[{"model": "claude-opus-4-8"}]` in Python. Exceptions exist: the Batches API rejects it, Microsoft Foundry, Vertex AI and Amazon Bedrock lack it, and Claude Platform on AWS is not listed. On those four platforms, `BetaRefusalFallbackMiddleware` on the client is the substitute.